**Q: New to this. I signed up for Claude Pro on my laptop and can't find the cancel button anywhere. Where is it?**

If you bought a Pro, Max, or Ultra plan on the web version of Claude (claude.ai) or in Claude Desktop for Mac, Windows, or Linux, the button is in the billing settings:

1. Log in on a web browser, or open the desktop app.
2. Click your initials or name in the lower left corner.
3. Select "Settings" from the menu.
4. Go to Settings > Billing.
5. Click the "Cancel" button.

Do this at least 24 hours before your next billing date to avoid another charge. Subscriptions started in Claude for iOS or Claude for Android are cancelled with those platforms' own steps.